# Worked example: reading the SEP-2577 deprecation timeline

A team maintains a Model Context Protocol (MCP) server that uses Roots, Sampling and Logging, the three core features deprecated by SEP-2577. They want to know how long they have to migrate. The versions below are labeled A and B for illustration only.

**Step 1: the starting point.** Call the specification version that includes SEP-2577 version A. The proposal, created on 2026-04-14, expected that version in June 2026. Deprecation starts with version A.

**Step 2: the first year.** Any specification version released within one year of version A's release keeps all three features fully functional. Suppose a version B comes out nine months after A. It falls inside the window, so Roots, Sampling and Logging work fully in B.

**Step 3: the extension.** Each version released inside the window supports the features for one year after its own release. For the imagined version B, that is nine months plus twelve months, or 21 months after version A. This is how the proposal gives implementations an extended migration window before the features are fully removed.

**Step 4: the assumption.** The calculation in step 3 holds only under the one-year-per-version support policy, which a separate SEP proposed and SEP-2577 assumes.

**Step 5: confirm against the specification.** SEP-2577, "Deprecate Roots, Sampling, and Logging", is a Standards Track proposal by Kurtis Van Gent with Final status. It stands as a historical record of the accepted design and does not reflect changes made to the protocol after finalization. Before fixing dates, the team checks the current MCP specification and its changelog, which hold the authoritative requirements.